Headstart, a software development company founded in December 2022, has a goal of remaining "AI-native" as it grows. According to Anthropic's case study on Headstart, this means using tools like Claude to maintain exponential productivity gains instead of scaling linearly with headcount, that is, instead of growing output only in step with the number of people it employs.